**A permission check that Claude Code added and then withdrew**

One Bash permission rule in Claude Code was introduced in 2.1.232 and removed in 2.1.233, with the changelog stating that a narrower form would come back in a later release. While it was in place, feeding a file to a command through redirection got the same permission check as naming that file in an argument, on every platform. The shell construct it covered was input redirection:

```
< file
```